# Troubleshooting: an organization invite request fails

**Symptom.** A call to `POST /v1/organizations/invites` returns an error instead of an invite. This is Create Invite, the Claude API's beta organization endpoint for inviting a user to join an organization by email.

**Read the specific code first.** Failures particular to Create Invite are named in the response body at `error.details.error_code`. Seven codes come with HTTP status 400:

- `already_member`
- `cannot_invite_emails_with_unverified_domains`
- `email_domain_not_allowed`
- `invite_already_exists`
- `org_member_limit_exceeded`
- `rbac_group_grants_owner_access`
- `rbac_group_owner_access_unconfirmed`

One code, `sandbox_egress_restricted`, comes with HTTP status 403. The status alone therefore cannot tell the seven 400 cases apart, and the `error_code` value is the thing to log. Like any method of the API, Create Invite can also return the general HTTP errors, so a handler needs a path for failures outside this list.

**Check for free seats.** Some plans draw their members from a finite pool of purchased seats. On those plans each invite takes a seat automatically, from the lowest tier that still has availability. If every seat is in use, the request fails with a 400 error, and the API does not buy another seat to complete it. Editing the body to point at a different tier is not possible, because Create Invite has no seat-tier parameter.

**Check the role.** In a Console or API organization, `role` must be `user`, `developer`, `billing` or `claude_code_user`, and `admin` is not assignable through the API. In a Claude Enterprise organization, it must be `user` or `managed`.